A home-repair app reads the second item of each response's `content` as the advice, on the assumption that Claude's reasoning always comes first. With `claude-opus-5-6`, this works for tricky plumbing questions and then crashes on "Which way loosens a screw?"

Thinking is on by default for `claude-opus-5-6`, so a `thinking` block can precede the answer. On a simple question, though, Claude might skip thinking and return the `text` block alone. Its place in `content` therefore varies, and the app should locate it by `type`:

```python
text = next((b.text for b in message.content if b.type == "text"), None)
```

Here `message` is the Python SDK's Messages API response. If the app also calls a Claude 4.6 or later model whose thinking is off by default, the request turns it on by sending `thinking: {"type": "adaptive"}`.